Marcus, the Owner of a Claude Enterprise organization at a game studio, has hired twelve programmers. They need a different set of Claude features from the artists, and he wants to define that set once.

A custom role does this. Owners, Primary Owners, and custom roles with Identity & Access set to "Can manage" can create one:

1. Go to Organization settings > Roles and click "Add role."
2. Enter a name, such as "Developer."
3. Select the groups to assign to the role.
4. Toggle each capability, or choose "All capabilities" or "All generally available."
5. Configure admin permissions.
6. Configure connectors.
7. Configure models.
8. Click "Save role."

Marcus also sets each programmer's member role to "Custom," because members with the User, Admin, or Owner role take their permissions from that role and not from custom roles.